In Anthropic's Small Business plugin, the ap-processor skill distinguishes two kinds of email about bills. A mail AP (accounts payable) label, folder or `bills@` alias yields a PDF attachment plus sender context, though the skill's intake reference warns that some vendors place the invoice in the message body with no attachment. A vendor portal notification email yields a link, not a document. Because that email alone is not a bill, the skill tells Claude to ask the owner to download the invoice or forward the PDF.